In the Compliance API, `error.details.error_code` works as a tiebreaker. A few error responses have the same HTTP status code and the same `error.type`, and this code separates them when the response includes it. Not every response does, so a handler cannot assume that the field exists. When it is absent, the message is what distinguishes those responses. Two values that appear on 400 responses are `transcript_page_read_limit_exceeded` and `api_key_not_restricted_to_organization`.